The ip-legal `clearance` skill, a first-pass trademark triage in Anthropic's claude-for-legal repository, limits how far it goes on three topics: trade dress, trademark dilution and famous-mark claims. It does not evaluate any of them beyond a preliminary flag. On dilution in particular, the skill notes that dilution under the TDRA requires a fame analysis, and it does not attempt that analysis.